**Hi! I'm building an internal audit dashboard for Claude Enterprise and would love panels for people, projects and uploaded documents next to the conversations. Will the Compliance API feed all of those?**

Each of those panels maps to something the Compliance API can retrieve. It covers six kinds of data for audit and export:

- activity
- chats
- files
- projects
- session transcripts
- users

Your people panel draws on users, the documents panel on files, the projects panel on projects, and the conversation views on chats and session transcripts. Activity is available as well.

Your code fetches these records by calling Anthropic's API, and they describe events after the fact. A dashboard built this way reports on usage but can't block a prompt. Blocking before the model runs is done with Inference hooks, a separate Claude Enterprise feature.